Commercial rates make up group 10, the final group of the Claude for Manufacturing onboarding interview. The `onboarding` skill has Claude ask the user for the rates and then show them once for a yes. After that approval they are saved as confirmed in the plant profile. The exception is when the rates are set in the environment, in which case that save does not apply.